An instructor teaching software evaluation asks her class whether a correct answer is enough to grade a coding model. Nate Schmidt, who works on evals at the AI coding agent company Cursor, says it is not. In Anthropic's July 2026 customer story, the right answer on CursorBench, Cursor's internal benchmark, is table stakes; the team scores whether the model understood what it was being asked. Schmidt says many evals hand over a well-defined problem with its constraints, while prompts from real users look different. In his words, "The model has to infer that the user has a problem and what they're trying to convey, identify the root cause, fix it, validate the fix, and report back."